Claude Code sometimes offers a suggested prompt that can be accepted with a key. Gareth, a systems administrator with years of terminal habits, keeps accepting these suggestions by accident, because his fingers use that key for something else. He has taken to deleting the unwanted text each time.

Claude Code 2.1.359 (January 5, 2027) made that key changeable. The release added the action `promptSuggestion:accept` to `keybindings.json`, Claude Code's key bindings file. The action belongs to the context `PromptSuggestion`. Gareth edits `keybindings.json` and binds `promptSuggestion:accept` in the `PromptSuggestion` context to a key that he won't press by reflex. That key then accepts a suggested prompt. Running `claude --version` confirms that his installation is 2.1.359 or later before he makes the edit.